**Which address does Anthropic actually check for the IP allowlist? And can our infrastructure tooling update the list, or is it click-only?**

Anthropic looks at the public IP address that a covered request arrives from and compares it with your organization's list of IP ranges. When that address isn't allowed, the request is denied.

There is a single list, and it applies to the entire organization. An organization admin or owner creates it in settings. It isn't limited to the settings page, because the Admin API lets you change the list from your own systems, which suits a team whose tooling already tracks its network ranges. IP allowlisting is in beta, so settings and behavior can change.